A global variable is how a PHP camping-gear marketplace currently tells its request hook which settings a Claude call was made with. The variable goes stale whenever someone forgets to update it.

The Anthropic PHP SDK already delivers that information. Every middleware, meaning code run around each HTTP request, gets a third argument: the request's `Anthropic\RequestOptions`, which merges the client's options with those of the individual call. Declaring an optional parameter gives access to options such as `fallbackState`:

```php
use Anthropic\RequestOptions;

$hook = function ($request, $next, ?RequestOptions $options = null) {
    // read from $options here; never modify it
    return $next($request);
};
```

The object is read-only in practice, because all middleware and all retries of the request share it. The SDK fills the third position on every call, so an existing callable whose third parameter means something else, such as a default label, must be rewritten.